**How do I hide the host's sockets from runner sessions? And is the `docker` group OK?**

*We have self-hosted Claude Code runners behind the Agent Proxy (public beta), some on VMs and some in containers.*

On a VM, two lines in the example runner unit do the hiding for the host's sockets under `/run` and `/tmp`:

```text
TemporaryFileSystem=/run:ro
PrivateTmp=yes
```

The `docker` group is not OK. Keep the runner's user out of it and out of similar groups, since a session runs as that user.

For runners in Kubernetes or Docker, the rules are about what you attach to the container. Don't mount a host socket or a host folder, for example with `hostPath`, and don't use the host's network.